**Q: Version header on the Claude API call that changes a workspace member's role: required or not? What value?**

It is optional. Update Workspace Member, the beta organization endpoint of the Claude API that sets a new workspace role for a User, accepts a header named `anthropic-version` whose value is a string. Anthropic's example request for this endpoint does include it, with the value `2026-10-21`. In curl, that header is written as:

```bash
-H 'anthropic-version: 2026-10-21'
```

It goes on the POST to `/v1/organizations/workspaces/{workspace_id}/members/{user_id}`, next to the `Content-Type: application/json` and `Authorization: Bearer $ANTHROPIC_API_KEY` headers that the same example sends.